To leave the organization admin portal in Claude for Government and reach the user view, scroll to the page footer and use the link labeled **Switch to user view**. People who are tenant administrators as well get one more option in that same footer for moving to the tenant side, labeled **Switch to tenant view**.